A push to a pull request doesn't always lead to a fresh review from Code Review in Claude Code. Sometimes the feature keeps what an earlier review concluded, and one title the **Claude Code Review** check run shows in that case is **Code review skipped — no new changes**. Anyone with write access to the repository who wants the latest push reviewed regardless can post the comment `@claude review` on the pull request.